Microsoft 365 is a single connector that covers two categories in the connector map of Anthropic's Small Business plugin. It counts as "Mail," a category it shares with Gmail, and as "a file store," which it shares with Google Drive. It is not in the plugin's manifest: the owner adds it as a custom connector. Salesforce, one of the plugin's CRM options, is owner-added in the same way and is likewise absent from the manifest.